**Where to change which sites Claude in Chrome can access**

Managing Claude's access to individual websites takes three clicks in Claude in Chrome, the browser extension offered on paid plans. Start with the Claude extension icon. Next, find the three dots at the upper right corner of the side panel and click them. The last click lands you on the Permissions page, and the entry to choose is "Extension settings."